**Q: A colleague claims companies that start with Tabnine for coding end up using it outside engineering work too. That surprised me. Is there anything to it?**

Your colleague's claim matches what Anthropic's case study on Tabnine reports. Once customers see the value in the context of coding, they often expand usage into two other areas: customer service and internal knowledge management. The case study says this makes Tabnine "stickier" within organizations. Note the word "often," which describes a common pattern and not every customer. Tabnine, an AI coding assistant that uses Claude, also reported a 20-30% decrease in monthly customer churn after integrating Claude.